With a hackathon clock running, a pair building a recycling-pickup scheduler wants the shortest correct Java that defines a coding helper they can call on all weekend.

Claude Managed Agents calls that definition an agent. A single call in the Java SDK's beta namespace creates it from a name, a model, a system prompt and a toolset:

```java
var agent = client.beta().agents().create(AgentCreateParams.builder()
    .name("Coding Assistant")
    .model(BetaManagedAgentsModel.of("claude-opus-5-6"))
    .system("You are a helpful coding assistant.")
    .addTool(BetaManagedAgentsAgentToolset20260401Params.builder()
        .defaultConfig(BetaManagedAgentsAgentToolsetDefaultConfigParams.builder()
            .permissionPolicy(BetaManagedAgentsAutoPolicy.builder().build())
            .build())
        .addConfig(BetaManagedAgentsWebFetchToolConfigParams.builder().enabled(false).build())
        .addConfig(BetaManagedAgentsWebSearchToolConfigParams.builder().enabled(false).build())
        .build())
    .build());
```

The returned agent is reusable and versioned. The pair stores its ID, passes it to each session they start, and keeps the create call out of the request path. The `auto` policy needs Java SDK 2.63.0+, and their event loop must answer paused calls, using `deny` when neither of them is watching.